# How the claude-md-improver Skill Scores a CLAUDE.md File

The CLAUDE.md Management plugin, kept at `plugins/claude-md-management` in the `anthropics/claude-plugins-official` GitHub repository, includes a skill named claude-md-improver that audits CLAUDE.md files against the current state of a codebase. Its reference file `quality-criteria.md` defines a rubric worth 100 points across six criteria. Commands/Workflows and Architecture Clarity carry 20 points each. Non-Obvious Patterns, Conciseness, Currency and Actionability carry 15 points each.

Scores move in steps of five. A 20-point criterion can receive 20, 15, 10, 5 or 0, and a 15-point criterion can receive 15, 10, 5 or 0.

## Commands/Workflows

Full marks of 20 require that all essential commands be documented with context. The build, test, lint and deploy commands are present, the development workflow is clear, and common operations are written down. A file with most commands but some missing context earns 15. Basic commands with no workflow earn 10, a few commands with many missing earn 5, and a file that documents no commands earns 0.

## Architecture Clarity

The 20-point level here describes a clear codebase map. Such a map explains the key directories, documents the relationships between modules, identifies entry points and describes data flow where that is relevant. A good structure overview with minor gaps is worth 15. A basic directory listing and nothing more is worth 10, vague or incomplete information is worth 5, and the absence of any architecture information is worth 0.

These two criteria together account for 40 of the 100 points.